**Q: I read that output styles in Claude Code were deprecated. Should I be moving everything into CLAUDE.md?**

That news is outdated, because the deprecation was reversed within days. Claude Code 2.0.30 (October 30, 2025) did deprecate output styles. At the time, it told users to review their options in `/output-style` and switch to `--system-prompt-file`, `--system-prompt`, `--append-system-prompt`, CLAUDE.md or plugins instead. Then version 2.0.32, released on November 4, 2025, un-deprecated output styles based on community feedback. The October notice is therefore no reason to migrate. Output styles gained features afterwards too: 2.0.37 added the `keep-coding-instructions` frontmatter option, and 2.0.41 let plugins share and install them.